Because an exam will surprise the students taking it, the advice is to brief everything. A law student who hopes a case-briefing session with Claude will reveal which cases are tested will not get that answer, since telling students what's on the exam is stated to be outside the job. The skill that draws this line is `/case-brief`, one of the skills in the law-student plugin that Anthropic keeps in its claude-for-legal repository.